# Remove, redact, or hook: choosing a control on a self-hosted Agent Proxy

A self-hosted Agent Proxy (public beta) carries the outbound traffic of Claude Tag sessions in a self-hosted environment. Before forwarding a request, it sends Anthropic a check that describes it. Three controls change what Anthropic receives.

| Control | What Anthropic gets | What the host gets |
| :- | :- | :- |
| Remove a header | The name, not the value | A request without that header |
| Redact a header or query value | `redacted-by-agent-proxy` in the check | The real value |
| Block or answer the request in a hook | The request isn't sent | The hook handles it instead |

**Remove a header** when the destination can do without it. A header you set the proxy to remove disappears from the forwarded request as well as from the check.

**Redact a value** when the destination needs it. The host and your request hook still see the real value. Redaction of query values is best effort, and these settings cover neither request paths nor GitHub traffic the proxy relays to Anthropic. Because redaction leaves the forwarded request unchanged, a request to one of Anthropic's own hosts still delivers the real values to Anthropic or the provider that serves the site.

**Install a request hook** on the proxy's machine when you want to decide about whole requests. The hook runs before the check is sent and sees each request to a host other than `api.anthropic.com`, including the body up to a size limit you can set. Its reach ends at the request: whatever the hook returns goes to the session and can appear in the transcript, and what Claude writes in the session, such as the command behind the request, still reaches Anthropic.